Choosing **Customer use** in the Verification Portal (portal.anthropic.com) is required of a platform's admin when the **Enterprise Frontier Safeguards** card under **Programs** doesn't mention customers. The selection is made when the portal asks, ahead of accepting the Enterprise Frontier Safeguards (EFS) terms for Claude Platform. An admin can't switch back from it on their own. If the portal never presents the option, setup stops and the question goes to the Anthropic account team.